**I just ran `helm install` for my MCP tunnel. How do I confirm that Claude can actually reach my server?**

Test it from Anthropic's side. For an MCP tunnel on Claude Platform (research preview) installed with the Anthropic Helm chart, put a URL of this form in a Managed Agent session or a Messages API request:

```
https://<route>.<your-tunnel-domain>/<path>
```

Here `<route>` is one of the keys you defined under `gateway.config.routes` in `values.yaml`, and `<path>` is the path at which that upstream MCP server serves. If you deployed Anthropic's sample MCP server, its route key is `echo` and its path is `/mcp`, so the address is:

```
https://echo.<your-tunnel-domain>/mcp
```